**Sorting every new hire by hand**

Each week, new staff arrive in Claude through the agency's directory, and Raymond then edits them one at a time: engineers get one level of access, clerks another, and a few supervisors need management rights. The directory already has groups for all of these people.

The **Group mappings** page of the Claude for Government organization admin portal removes that chore. It maps directory groups to seat tiers, which decide the models a member can use and how much, and to roles, which decide what a member can manage. Users added through the directory then land in the right place automatically.

Raymond would map the engineering group to one tier and the clerks' group to another. If he cannot find the tab, note that Group mappings appears in the navigation only when it applies to the organization.